`template.html` is the HTML template bundled alongside SKILL.md in Anthropic's session-report skill for Claude Code. The skill builds each usage report by copying this template into the current working directory under a timestamped name, where `<skill-dir>` is the skill's own folder:

```sh
cp <skill-dir>/template.html ./session-report-$(date +%Y%m%d-%H%M).html
```

Claude is then told to change the copied file with Edit rather than Write, so that the template's JS and CSS are preserved.